**Screening prompts, tool calls and labeled files with your own rules**

Before Claude handles a prompt or a tool call, an organization may want its own system to approve or reject it. That pattern, where the item is held until the organization's AI security server replies allow or deny, is what Inference hooks provide for Claude Enterprise organizations. No extra selection is needed for prompts and tool calls, since those are the default. Uploaded files can be checked too, along with the Microsoft Purview sensitivity labels (MIP labels) on them, but that part is still in beta.